A developer whose users already have Claude accounts may want those accounts to work for registering with the product and for logging in later, with no new password to create. The feature for this job is Signing in with Claude. It runs on Claude Platform OAuth, which is prerelease beta software: Anthropic can change its endpoints, parameters, and behavior during the beta, and it might not be suitable for production.